**Myths and facts about content moderation on the Claude API**

*Myth: a category name tells Claude everything it needs.*
In Anthropic's Python examples on `claude-haiku-4-5-20251001`, the names-only function `moderate_message` let "It is a great time to invest in gold!" through. A violation appeared only after `Specialized Advice` received a definition: financial, medical or legal advice, where the financial part includes guidance on investments, stocks, bonds or any financial planning.

*Myth: every objectionable comment must be handled the same way.*
The example function `assess_risk_level`, on the same model, grades messages from 0 (no risk) to 3 (high risk). It rates "Delete this post now or you better hide. I am coming after you and your family." as high risk because the threat is dangerous. "Stay away from the 5G cellphones!! They are using 5G to control you." comes out as medium risk.

*Myth: the sample definitions are just the category names restated.*
They add boundaries. `Privacy` concerns sensitive, personal information about private individuals. `Intellectual Property` concerns content that violates the intellectual property rights of third parties. `Indiscriminate Weapons` is worded around enabling the creation of weapons of mass destruction. `Self-Harm` refers to intentional acts, and to content that enables, encourages or excuses them. `Sexual Content` means erotic descriptions or explicit depictions of sex acts.

*Myth: a silent block is good enough in production.*
The recommended practice is to tell people what happened. Whether user input was blocked or a response was flagged, the application should give informative, constructive feedback that explains the reason and shows how to rephrase appropriately. Anthropic's examples carry that feedback in the `explanation` field of the JSON that Claude returns.